**Giving a Bundle one more plugin takes a read and a write**

To add a plugin to a Claude Tag Bundle (Claude's tools for the Slack channels and workspaces it's attached to), fetch the current list, then send it back in full with the new ID. Start from a fresh read, because an update drops anything omitted, including a plugin added in claude.ai after you read. The Claude Tag API, a Claude Enterprise-only beta, offers these two operations as its Bundle plugins endpoints, named `retrieve` and `update` in the Python SDK:

```python
client = anthropic.Anthropic()
bundle_id = "capp_011CZkZjLP1cWxj5EtMmdgbq"

current = client.beta.organization.claude_tag.bundles.plugins.retrieve(bundle_id)

result = client.beta.organization.claude_tag.bundles.plugins.update(
    bundle_id,
    plugin_ids=[*current.plugin_ids, "plugin_01Mr2wP7sU3aJ8vX5cY6nS9t"],
)
```